**Which packages a C# MCP chatbot client depends on**

To connect a C# console program to a Model Context Protocol (MCP) server and to Claude, the MCP example client depends on four packages. The MCP client types come with `ModelContextProtocol`, and `AnthropicClient` comes with `Anthropic`. The application builder is provided by `Microsoft.Extensions.Hosting`, and the chat client abstraction by `Microsoft.Extensions.AI`. Each is installed from inside the project folder, after the project itself has been created under the name QuickstartClient (.NET 10.0 or higher):

```bash
dotnet new console -n QuickstartClient
cd QuickstartClient

dotnet add package Anthropic
dotnet add package Microsoft.Extensions.AI
dotnet add package Microsoft.Extensions.Hosting
dotnet add package ModelContextProtocol
```